The pattern selection guide in Anthropic's "Building Effective AI Agents" says parallel workflows, in which several agents run at the same time, work best when multiple perspectives improve quality, independent analyses can run simultaneously, speed matters more than coordination overhead, or risk assessment requires diverse viewpoints. It says multi-agent systems work best for complex problem-solving requiring diverse expertise, research and analysis projects, dynamic customer interactions spanning multiple systems, and strategic planning and decision support.